An engineering manager has three new hires who will maintain the company's video consultations, and she wants an order in which to teach them. The Zoom plugin's ui-toolkit/web skill lays out a three-level learning path for the Zoom Video SDK UI Toolkit, a pre-built video UI library.

Beginner starts with reading the SKILL.md overview and following Quick Start - Composite, where the full UI sits in one container. The learner then generates a JWT on the server, joins a first session and explores the available features.

Intermediate means trying Component Mode, which uses individual UI pieces, then adding event listeners, customizing the theme, adding virtual backgrounds and integrating with a framework.

Advanced covers accessing the underlying Video SDK, subscribing to quality statistics, handling all edge cases, implementing custom layouts and building a production-ready app. Each level has five steps, so she assigns them in sequence.